**Q: I'm fairly new to this. Why wouldn't you just run all your tests on every change? It seems safest.**

Many organizations do exactly that, and Sachin Malhotra, in his September 2026 article about continuous integration (CI) at Anthropic, grants that it works up to a point. His objection is that it doesn't scale: CI gates become increasingly long, expensive and untrustworthy. He adds a second reason that is specific to coding agents. Humans are good at working out which test failures don't apply to them, while agents need more context and direction. Given a specific set of valid tests, he says, agents can self-verify and iterate more effectively. Anthropic uses a test selection service to choose the tests for each change.